**Q: Suppose I leave dynamic workflows turned off and use only plain sessions. Does Claude Managed Agents become HIPAA eligible then?**

It doesn't. Claude Managed Agents is not eligible for HIPAA, and that status applies to all Managed Agents sub-features. It isn't something that dynamic workflows introduce, so disabling the `workflows` setting in the agent's `multiagent` block leaves it unchanged.

With the setting on, the answer is the same. Dynamic workflows (the beta feature that lets an agent write programs that run many agents) and workflow runs (the executions of those programs) are sub-features of Managed Agents, and neither is HIPAA eligible.